**"This channel is shared across multiple workspaces" in Claude Tag**

Claude Tag, the Claude app for Slack, may reply in a channel: "This channel is shared across multiple workspaces, and Claude can't verify whether it includes guests, so Claude can't respond here." Despite its opening words, the message comes from the guest check and not from workspace sharing. The admin setting **How should Claude work in channels with guests** is set to **Restrict** for the scope covering the channel (the channel, its workspace, or the **Slack** page), and the membership can't be verified. Most often the cause is a channel shared across an Enterprise Grid organization.